Anders already has a release script made of plain git commands, and he'd like it to mark releases of his Claude Code plugin without calling another tool.

Claude Code allows that. The `claude plugin tag` command is one way to create a release tag, and running git directly is another, using the form `<plugin-name>--v<version>`:

```bash
git tag secrets-vault--v2.1.0
```

The condition is that Anders keeps two values in sync himself: the `version` in `plugin.json` and the version in the plugin's marketplace entry. `claude plugin tag` compares those two when the plugin directory is inside a marketplace checkout, so by going around it he takes over that job. The version in the tag name must also match the `version` field in the tagged commit's `plugin.json`.